A voice-ordering kiosk uses Claude, and customers walk away during slow replies. The developer tracks accuracy, cost and response time, and is unsure how to juggle all three while speeding things up.

In a hillclimb, which repeatedly changes a Claude-powered app and reruns a fixed eval, choosing one goal sorts this out. The goal sets three things for the rest of the loop:

1. The primary target that the analyzer, the step examining results, is pointed at each round.
2. The metric that the stopping condition is phrased against.
3. The guardrails, which are all the other recorded metrics.

With latency as the goal, the analyzer aims at latency and the stopping condition is stated in latency. Accuracy and cost become constraints that must not regress outside noise, and the loop does not try to improve them.